**Requirements of the `updated_at` filters**

`updated_at[gte]` and `updated_at[gt]` set a time to read Claude Academy enrollments from, while `updated_at[lte]` and `updated_at[lt]` set a time to read to. In the Admin API, all four need `order_by=updated_at` and a time that includes a time zone.

```
GET /v1/organizations/academy/enrollments?order_by=updated_at&updated_at[lt]=2026-10-08T18:04:10Z
```

The two "from" filters aren't exact: their results can include enrollments whose last change came slightly before the time you gave.